2026-02-09 is the date on the first release of the Zoom plugin's Team Chat skill documentation. That release explained API selection, environment setup and webhooks as core concepts, and it also contained a complete example of chatbot setup, a reference for message cards and a common-issues troubleshooting guide. The version history of `build-zoom-team-chat-app`, in the `anthropics/knowledge-work-plugins` repository, records it as v1.0 with the description "Initial comprehensive documentation".